**Reading a file larger than 4 MiB from a mod**

A file bigger than 4 MiB is over the one-file limit that Claude Code sets for mods, which covers both reading and writing through `$.fs`. From v2.1.326 onward, such a file can be read one piece at a time, with the position and size of each piece given in bytes. This JavaScript call uses byte values of 0 and 1,048,576:

```js
$.fs.read(path, { offset: 0, length: 1048576 })
```

The options that enable this are `offset` and `length` on `$.fs.read`.